**Having Claude do work in CI, not just review**

Implementing a change because someone asked in a PR comment, or generating a report on a schedule, is beyond what a review service does. These are jobs you would normally write a GitHub workflow for, and Claude can run inside one, triggered by a comment, a schedule, or any other GitHub event. Progress can be followed step by step in the Actions tab. The piece that makes this possible is the Claude Code GitHub Action, referenced as `anthropics/claude-code-action@v1`.